# Zoom Video SDK: Windows and Web Compared

The Zoom plugin in Anthropic's knowledge-work-plugins repository is a Claude plugin for planning, building and debugging Zoom integrations. Its video-sdk skill includes a singleton hierarchy guide, which explains how to move from the Web SDK's root object to each feature and sets the Web SDK beside the Windows one.

| Aspect | Windows SDK | Web SDK |
|---|---|---|
| Root object | `IZoomVideoSDK` | `VideoClient`, returned by `ZoomVideo.createClient()` |
| Feature access | Helpers such as `getVideoHelper()` | Stream and clients (`getMediaStream()`, `getChatClient()`) |
| Video rendering | Canvas API or Raw Data Pipe | `attachVideo()`, which returns a VideoPlayer |
| Events | Delegate callbacks | `client.on('event', handler)` |
| Maximum depth | 5 levels | 4 levels |

The four Web levels are numbered 0 to 3. Level 0 applies before the SDK is initialized, for compatibility checks such as `ZoomVideo.checkSystemRequirements()`. Level 1 is the `VideoClient`, which manages the session lifecycle and hands out clients, as in `client.join(...)` and `client.getChatClient()`. Level 2 holds both the Stream for media (`stream.startVideo()`, `stream.attachVideo()`) and the feature clients (`chatClient.send(...)`). Level 3 is participant information, such as `user.bVideoOn` and `user.displayName`.

Where Windows code uses delegate callbacks, Web code registers every event through `client.on()` with a callback that receives a payload. The guide lists four session events: `connection-change`, `user-added`, `user-removed` and `user-updated`. It lists three video events: `peer-video-state-change`, `video-active-change` and `video-capturing-change`.

```javascript
client.on('user-added', (payload) => { ... });
client.on('video-active-change', (payload) => { ... });
```